**Q: We're considering switching our Foundry deployment from Anthropic-hosted to Azure-hosted. Our prompts rely on system messages added mid-session. What would we give up?**

Seven models drop off the supported list. For mid-conversation system messages (`role: "system"` entries inside the Messages API `messages` array), Microsoft Foundry (hosted on Anthropic) lists these and Microsoft Foundry (hosted on Azure) does not:

- Claude Fable 5.2, Claude Fable 5.1 and Claude Fable 5
- Claude Mythos 5.2, Claude Mythos 5.1 and Claude Mythos 5
- Claude Opus 5.6

That is the whole Fable family, the whole Mythos family and one Opus version. Six models appear under both hosting options: Claude Opus 5.5, Claude Opus 5, Claude Opus 4.8, Claude Sonnet 5.6, Claude Sonnet 5.5 and Claude Haiku 5.5.